`.container(response.container().get().id())` is the second of two steps for programmatic tool calling in the Anthropic Java SDK. It goes on the next Claude API request and carries the container id from the prior response. The first step happens on the tool definition, which names its allowed caller. The feature is non-beta, and its key types are `CodeExecutionTool20260120`, `Tool` and `ContentBlockParam`.

```java
// on the tool
.addAllowedCaller(Tool.AllowedCaller.CODE_EXECUTION_20260120)

// on the next request
.container(response.container().get().id())
```